Rewriting an app for a different runtime, framework or language in a nearly black-box setup becomes possible by chaining two steps, according to JetBrains CTO Vladislav Tankov. First, an agent produces specifications based on the existing app. Then an agent implements an app from specifications, which JetBrains supplies in text and image form when building sophisticated IDE-like apps. Tankov described this long-running agentic-coding experimentation in an August 2026 Anthropic interview as a popular use of Claude Fable 5.